**Google's role in support: just the invoices?** *The product name says "Anthropic managed", so I figured Google only collects the money.*

Billing is one of three areas. For Claude Models on Google Cloud (Anthropic managed), the Claude API that Anthropic runs and you reach through a Google Cloud project, Google Cloud Support looks after:

- your Google Cloud account
- access
- billing

So account and access matters go to Google as well, at https://cloud.google.com/support. The words "Anthropic managed" describe who runs the API. Anthropic Support takes the questions about Claude itself, such as models, API errors, and rate limits, while those three areas stay with Google Cloud Support.